At the start of a project, researchers read, reconcile and design, working across published literature, public databases and their own lab's earlier results. Anthropic says Claude Science shortens this cycle, in part by reviewing and synthesizing literature across primary sources, with citation verification carried out by the background reviewer. In the Claude Science product guide, this early phase of the research lifecycle is called "Discover and plan."